`max_tokens` values written for Claude Haiku 4.5 remain valid on Claude Haiku 5.5, but thinking tokens count toward the limit. Since Claude Haiku 5.5 has adaptive thinking on by default, part of the allowance can go to thinking even when the request never asks for it. With a small `max_tokens`, the response can end after a `thinking` block, before the model has written any text.